**`/rewind` after `/code-review --fix`**

`/code-review --fix` in Claude Code reviews your changes and applies the findings to your working tree. A background review makes those edits outside your session's checkpoints. Afterward, `/rewind` restores only the files Claude had already edited in your conversation, and the review's edits to other files remain, so revert those with git. A review that runs in the foreground edits during your own turn, which means `/rewind` restores its edits as usual.